**Q: Getting 400 `repository_read_only` when adding a repo to a Claude Tag Bundle. Meaning?**

Your Update Bundle Repositories request (Claude API, beta) added an entry to `repositories`, the write-access list, that would raise read-only access the Bundle already grants, and the body didn't include `read_only_repositories`.

There is a mirror-image error, 400 `repository_writable`. It appears when an entry added to `read_only_repositories` names a repository the Bundle has write access for while `repositories` is missing from the body.

Both errors depend on the other list being omitted. When you intend to switch a repository's access level, send the two lists together in a single request. You'll find either code in `error.details.error_code`.